**Persisting effort levels through Claude Code settings**

Keeping a distinct effort level for each model is the job of the `modelSettings` key. A fallback for models lacking such an entry goes in `effortLevel`, limited to `low`, `medium`, `high`, and `xhigh`. Your user settings file ignores that top-level key for Opus 5.5, Sonnet 5.5, Haiku 5.5, Fable 5.2, and newer. `max` is not a valid level in either place. Turning on ultracode (dynamic workflow orchestration) happens through its own key:

```json
{
  "effortLevel": "medium",
  "ultracode": true
}
```